The `404` response of the Access Transparency inclusion endpoint (`GET /v1/compliance/transparency_log/inclusion`, beta) covers two cases and does not say which one applies. If the index came from an event the Activity Feed served, the condition is transient: a checkpoint (signed log statement) covering it is published shortly, so retry after a short delay. If the feed never served that index, the Compliance API gives the same `404`, with no promise that a covering checkpoint is ever published.